After reading the first email of a four-part series, a plumbing business owner replies "yes, looks good." He wonders whether the remaining three are now on their way to the prospect.

With the outreach-composer skill from Anthropic's Small Business plugin, they should not be. Approval is required per batch and per stage, and approving message one does not approve messages two through four. Claude is to state what will happen and wait for a yes. The skill's example names the count, the recipient, the period and the sending address:

```
4 messages to Dana Whitfield over 21 days, from ray@okonkwomechanical.com.
Queue it?
```

The gotchas file gives the reason: email goes out under the owner's name to real customers and prospects, and there is no undo. One wrong send can cost a relationship the owner has spent years on.